**Q: Can I just ask questions about particular browser features with Modern Web Guidance, or is it purely for "build me this" requests? I'm trying to get my head around Container Queries.**

You can ask about specific features, and Container Queries is one of the examples named in the plugin's Claude marketplace listing. The others are View Transitions, Popover API, Anchor Positioning, and scroll-driven animations. When you ask about a modern feature such as these, a coding agent using Modern Web Guidance consults the latest standards-based patterns. Asking about a feature is one of the ways to invoke the plugin's skill directly, alongside implementation requests and the `/modern-web-guidance` command.